Full admin control over the key already goes to your AWS account through the sample key policy for Claude Platform on AWS, in this statement:

```json
{
  "Sid": "AccountRootAdmin",
  "Effect": "Allow",
  "Principal": {
    "AWS": "arn:aws:iam::<AWS_ACCOUNT_ID>:root"
  },
  "Action": "kms:*",
  "Resource": "*"
}
```

For that reason, picking key administrators is unnecessary while you create the AWS KMS key for CMEK (customer-managed encryption keys). Leave every administrator unselected when the Create key wizard reaches Define key administrative permissions.